# Design Note: Giving Claude Access to a Team's Project Tracker

**Goal.** Team members want Claude to work with their project management tool from several computers.

**Approach.** The team will use a remote Model Context Protocol (MCP) server, one hosted on the internet, and add it to Claude as a Custom Connector, the Claude feature that connects to such servers. Project management tools are among the services that remote MCP servers can integrate with. The same approach would extend later to the team's documentation system, its code repositories or any other API-enabled service.

**Why remote.** With a local MCP server, every device would need its own installation and configuration. A remote server is reachable from any MCP client that has an internet connection, and that accessibility is its main advantage.

**Authentication.** The team should expect a sign-in step, since most remote MCP servers require one to protect their resources. The mechanism is set by the server's implementation and is commonly OAuth, an API key, or a username and password. During setup, the user may be sent to a third-party authentication provider or may fill in a form shown within Claude. When that finishes, Claude sets up a secure connection to the server. The server should come from a trusted source, and the requested permissions should be reviewed during this step.

**Tool permissions.** Remote servers often expose several tools with differing capabilities, and Claude need not be allowed all of them. Clicking the connected server in Claude's Connectors settings opens the controls for turning individual tools on or off, setting usage limits and adjusting other security parameters. Configured this way, Claude performs only the actions that were explicitly authorized.